# Pre-Launch Checklist: Input Files and MCP Credentials

Before calling `client.beta.sessions.create` for Claude Managed Agents (beta, TypeScript SDK), confirm the items below. They apply when a session, meaning one run of a stored agent, needs a data file, an authenticated MCP server (an external tool server), or both.

- **The file is already uploaded.** A session refers to a file by ID, so `client.beta.files.upload` comes first and returns the `file.id` you need.
- **The file has a mount entry.** Add an object with `type: "file"`, `file_id` and `mount_path` to the `resources` array.
- **The agent declares the server without secrets.** The `mcp_servers` array passed to `client.beta.agents.create` holds entries like `{ type: "url", name: "my-tools", url: "https://my-mcp-server.example.com/sse" }`. Authentication has no place there.
- **The credentials are in a vault.** A vault holds credentials for MCP server URLs, and the session receives one or more of them in `vault_ids`.
- **The agent ID is a stored one.** Agents persist, so creation belongs in setup and not in the request path.

For the file case:

```typescript
import fs from "fs";

const file = await client.beta.files.upload({
  file: fs.createReadStream("data.csv"),
});
const fileSession = await client.beta.sessions.create({
  agent: { type: "agent", id: agent.id, version: agent.version },
  environment_id: environment.id,
  async_tools: { type: "enabled" },
  resources: [{ type: "file", file_id: file.id, mount_path: "/data.csv" }],
});
```

For the MCP case, where `vault` was created earlier:

```typescript
const mcpSession = await client.beta.sessions.create({
  agent: agent.id,
  environment_id: environment.id,
  async_tools: { type: "enabled" },
  vault_ids: [vault.id],
});
```